**I've been building integrations for years, and my habit is that once a webhook request passes the sender check, I read the body as is. Fine for Zoom Team Chat too?**

Not according to the security guidance in the team-chat skill of the partner-built Zoom plugin for Claude, found in the anthropics/knowledge-work-plugins repository on GitHub. Verifying the request through Zoom's mechanism for Team Chat subscriptions is one recommendation there, and handling the payload is a separate one. The wording is: "Treat webhook payloads as untrusted input; validate fields before using them." So the payload, meaning the data that a Team Chat webhook request carries, gets its fields checked before your code acts on them.